Shortening a beta string, dropping its date or swapping in a newer date produces a value that differs from what the Claude API feature documents. Experimental features are enabled by name, and the rule is to always use the exact beta feature name as documented for that feature. Names typically resemble `feature-name-YYYY-MM-DD`, but that is a tendency rather than a recipe. Copy the whole name, as in this Python SDK call for the context editing beta:

```python
client = Anthropic()

response = client.beta.messages.create(
    model="claude-opus-5-6",
    max_tokens=1024,
    messages=[{"role": "user", "content": "Hello, Claude"}],
    betas=["context-management-2025-06-27"],
)
```